# Worked Example: From One Teardown to a Weekly Rescore in Claude Cowork

Priya, a product designer, has finished scoring competitor screens against her team's heuristics in Claude Cowork, using the folder `Competitive/Teardown-Q2` on her computer. Competitors ship weekly and a static teardown ages fast, so she makes the work repeatable in three moves.

**First, a skill.** Priya spends a few minutes telling Claude her rules, including her severity scale and how she frames patterns to steal and avoid. She then saves the task as a reusable skill:

```
Make what we've done in this task so far into a skill called /heuristic-audit.
```

She reviews the result and saves it if Claude hasn't already done so. Later runs follow her standards.

**Second, an artifact.** Publishing the scorecard as an artifact gives product leadership a single link:

```
Publish that teardown scorecard as an artifact. Keep a "what changed since last quarter" note at the top.
```

The scorecard is refreshed by re-running the skill or by scheduling it.

**Third, a scheduled task.** Priya could open Scheduled in the sidebar, but she asks Claude directly:

```
Set up a scheduled task for Mondays at 10am: check Competitive/Teardown-Q2 for new screenshots and re-run /heuristic-audit, updating the scorecard and flagging any heuristic where a competitor overtook us.
```

One condition applies because the folder is on her computer. The machine has to be on and awake with the Claude desktop app open so that Claude can access the folder during the task. From then on, Priya drops new screenshots into the folder and the Monday run picks them up.